# Troubleshooting With Claude Code: What to Hand Over for Each Symptom

One rule runs through every entry below: give Claude Code the artifact itself. Errors, logs, screenshots, and plan output can be pasted directly into the prompt, and typing `@` references a file. Claude then reads the original material and not your description of it.

**Symptom: the build fails.** Paste the error output into the prompt first, then send:

```text
here is a build error. fix the root cause and verify the build succeeds
```

If the output is already saved to a file, reference it with `why is the build failing? @build.log`.

**Symptom: a console shows a failure, such as a Kubernetes pod that is failing.** Paste, drag, or @-mention a screenshot, then ask for both the cause and the fix:

```text
here is a screenshot of our Kubernetes dashboard. walk me through why this pod is failing and give me the exact commands to fix it
```

**Symptom: production is returning errors.** State what is happening, when it began, and which places to examine:

```text
the checkout endpoint started returning 500s an hour ago. check the logs, recent deploys, and config changes, then tell me the most likely cause
```

**Symptom: you need an answer from logs and have no query written.** Claude Code can write the query, run it, and report what stands out. This entry has a prerequisite: the data warehouse or log store must be added as a claude.ai connector or an MCP server, the two ways to connect it.

```text
show me all failed logins for the auth service over the past 24 hours. write the query, run it, and tell me what stands out
```